`Anthropic::BedrockMantleClient` and `Anthropic::BedrockClient` are the two Amazon Bedrock clients in the Anthropic Ruby SDK. `Anthropic::BedrockMantleClient` works with the `bedrock-mantle` endpoint and requires the `aws-sdk-core` gem. `Anthropic::BedrockClient` works with the `InvokeModel` API on the `bedrock-runtime` endpoint, and its required gem is `aws-sdk-bedrockruntime`. Each class therefore has its own endpoint and its own gem dependency.